**Is the cheaper research prompt free of downsides?**

A market-research startup runs Claude Opus 5.6 over web search to build competitor profiles, and the founder wants a lower bill. One option is a system prompt instruction, placed at the start:

```text
Keep each tool output small. Use narrow search terms and print only the few lines or the one section you need. Widen only if the first look misses. The reader sees only your final answer, not your research, so anything you found and left out is lost to them.
```

It involves a trade. In Anthropic's testing, it reduced needless research and cut cost by 10–33 percent on document and research tasks, while scores on web research and workflow evaluations fell slightly. Since this product is web research, the founder compares profiles made with and without the text before adopting it. It isn't recommended for coding.